For a birdwatching app, a developer extends the sightings agent so that it can read a regional rarities website. Web tools already work on the server, yet the updated agent is rejected with a `400` error, and the message names the new site's domain as not allowed.

On self-hosted Claude Managed Agents, the server's `web_tools` settings include limits on what agents can read. An agent that exceeds them is refused both when it's saved and when a session is started with it. This cause is recognizable at the end of the error message, which names either a domain that isn't allowed or a maximum content size.

The fix is to update the agent so that it stays within the server's limits. Here, that means dropping the disallowed domain from the agent. A message about a maximum content size calls for bringing the agent within that size limit.